A patient-advocacy researcher is following a small study. Web searches turn up a single sponsor release that mentions it and almost nothing else. He asks whether a forecast will treat the study as missing.

It should not. In Anthropic's Clinical Trial Forecast skill (anthropics/life-sciences repository), a run with web search but no registry connector and no web fetch builds trial records from search results. The skill tells Claude to write

```
"found": false
```

only if no search result shows that the trial exists. Thin evidence does not meet that condition. If the sponsor's release shows the trial exists, the record is filled with whatever fields the results state, and the remaining fields stay `null` or `[]`. The false value is reserved for the case where the searches show no sign of the trial.